`generate-account-plan`, a command in the partner-built Common Room plugin from anthropics/knowledge-work-plugins, gives Claude two rules about evidence directly after its output template. The wording is: "Ground every insight in actual data. Flag explicitly when data is thin or unavailable." The first rule covers each insight in the account plan, and the second requires Claude to state openly where little or no data exists.